**We might change clouds next year. If we build on the Messages API, is faster inference going to follow us?**

The feature has Messages API support on all five platforms that list it, but your model may not carry over. Fast mode, the premium-priced option for higher output tokens per second, covers these models in the Messages API:

- **Claude API:** Claude Fable 5.2, Claude Mythos 5.2 and Claude Opus 5.5, plus Claude Opus 5 in research preview.
- **Claude Models on Google Cloud (Anthropic managed):** Claude Fable 5.2, Claude Mythos 5.2, Claude Opus 5.6 and Claude Opus 5.5.
- **Claude Models on Google Cloud (Google managed):** Claude Fable 5.2, Claude Mythos 5.2 and Claude Opus 5.6.
- **Microsoft Foundry (hosted on Azure):** Claude Opus 5.5.
- **Microsoft Foundry (hosted on Anthropic):** Claude Fable 5.2 and Claude Mythos 5.2.

Foundry uses `-fast` model deployments instead of `speed: "fast"`.